**Q: A prospect just failed the Enterprise Frontier Safeguards criteria that Anthropic approved for our platform. That settles it as ineligible, I take it?**

Not yet. Criteria that Anthropic approved in writing are the first check when your platform onboards a customer for Enterprise Frontier Safeguards (EFS), but they aren't the last one. When a customer doesn't meet them, you also check Anthropic's eligibility list.

Keep a record of the check you already ran, with three items: the criteria you applied, the date, and the result. That record is expected whether the customer passed or failed. The order is written criteria first and the eligibility list after a failure. A customer who meets the criteria and has a direct agreement with you can be marked as eligible without the list.